The endpoint `https://bedrock.{region}.amazonaws.com/anthropic` receives Claude Managed Agents requests on Amazon Bedrock, where the feature is in beta. In Python, one SDK client sends those requests to that address and picks up credentials from the default AWS credential chain. That class is `AnthropicBedrock`, created like this:

```python
from anthropic import AnthropicBedrock

client = AnthropicBedrock()
```